Before each code review, Tomás exports a JSON record from an internal system, saves it to disk, and tells Claude Code to open the file. The system has an MCP server that is already connected, and the export step feels redundant.

It is redundant if the server exposes that record as an MCP resource. When Tomás references a resource with an @ mention, in the format `@server:protocol://resource/path`, Claude Code fetches it automatically and includes it as an attachment. JSON is no obstacle, because a resource can contain any content type the server provides, including text, JSON, and structured data.

Claude Code also automatically provides tools to list and read MCP resources when servers support them, so he has nothing extra to set up for that. The automatic attachment doesn't happen with `claude -p`, where the mention stays plain text.